**Seeing which model and prompt a Bedrock session's agent uses**

The model, system prompt, skills and tools behind a Managed Agents session on Amazon Bedrock are visible in the example response of the Claude API's beta Archive Session endpoint. There the model ID is `us.anthropic.claude-sonnet-5-5`, stored in `model` next to `effort`, `inference_geo` and `speed`. The prompt is in `system`, with `skills`, `tools`, `mcp_servers` and `multiagent` beside it, plus `id`, `name`, `description`, `type` and `version`. All of these sit inside one top-level field of the session, `agent`.